Dana, a freelance illustrator on Claude's Pro plan, adds a design tool's connector and sees **How do you want to sign in?** She hesitates over **Continue with Claude**. Will the tool learn how she logs in to Claude, or run up charges on her account?

This is signing in with Claude, a beta option for connectors with a Verified listing. The design tool never receives the credentials that Dana uses to sign in to Claude. It gets an ID token with the details she approved, and Claude's approval page shows her the OAuth app's name and what the app asks for. If the request covers only her user identifier, email address and name, approving it doesn't let the app use Claude on her behalf or bill her. If she prefers, **Use a different login** opens the tool's usual login page.